Architecture validation, feature development, rapid bug resolution and an extra layer of code review are the tasks for which one Indian nonprofit's core engineers turn to Claude Code. The team belongs to Adalat AI, which makes justice technology for courts, and Anthropic's customer case study on the organization lists these four uses as part of how it sped up its engineering.